A base price of $5 per million input tokens and $25 per million output tokens does not always buy the same token limits among older Claude Opus models. At that rate, 1M tokens of context and 128K tokens of output come with Claude Opus 4.6, Claude Opus 4.7, Claude Opus 4.8 and Claude Opus 5. The same money gives just 200K of context and 64K of output on Claude Opus 4.5. An older Opus model that keeps the 1M and 128K limits for less, at $4 input and $20 output, is Claude Opus 5.5.